**Q: How do I know when my Claude message batch is done? I'm on the Rust SDK.**

Poll it. A batch has a `processing_status` field, and you keep re-fetching the batch until that field equals `MessageBatchProcessingStatus::Ended`. Starting from the `batch` returned by `create`:

```rust
let batches = client.messages().batches();
let mut batch = batches.create(requests).await?;

while batch.processing_status != MessageBatchProcessingStatus::Ended {
    tokio::time::sleep(std::time::Duration::from_secs(60)).await;
    batch = batches.retrieve(&batch.id).await?;
}
```

This loop pauses for 60 seconds between checks and replaces `batch` with the fresh copy from `retrieve`, which is why the variable is declared `mut`. The sleep call needs tokio's `time` feature. Once the loop exits, read the outcomes of the Message Batches API job with `batches.results(&batch.id)`.